**`acceptEdits` mode and build-tool config files in Claude Code**

`acceptEdits` mode in Claude Code began prompting before certain writes in version 2.1.160, released on June 2, 2026. The prompt applies to build-tool config files that grant code execution. Examples include `.npmrc`, `.yarnrc*`, `bunfig.toml`, `.bazelrc`, `.pre-commit-config.yaml` and `.devcontainer/`; the list is not exhaustive.